A farm management app's tool-handling code was written on the assumption that each response contains one kind of tool call. The app uses both server tools and client tools, the latter being functions the app runs itself, such as a soil sensor reader. On Claude Opus 5.5 the assumption seldom caused trouble. On Claude Opus 5.6, sensor readings sometimes never get fetched, and the logs show no API failure.

Claude Opus 5.6 calls server and client tools in the same response more often than Claude Opus 5.5 does. This is a behavior difference that can affect an application even when the API returns no error, so error monitoring alone may not reveal it.

Any application that uses both kinds of tools should check its tool loop when switching. Here the developer tests the loop with a response containing both kinds and confirms that the sensor call still runs.